**Host pattern covers our git server in Claude Code. How do I also allow any marketplace under one local folder?**

Add a `pathPattern` entry. In the managed-only `strictKnownMarketplaces` allowlist, it allows filesystem marketplaces alongside the `hostPattern` entries that cover network sources:

```json
{
  "strictKnownMarketplaces": [
    { "source": "hostPattern", "hostPattern": "^github\\.example\\.com$" },
    { "source": "pathPattern", "pathPattern": "^/opt/approved/" }
  ]
}
```

The required `pathPattern` field is a regex that Claude Code matches anywhere in the `path` of `file` and `directory` sources. Start it with `^` to pin a prefix: `"^/opt/approved/"` matches paths that start with `/opt/approved/`, while the same text without `^` could match in the middle of a path.